**Q: I asked an AI tool to research my startup idea, and everything it found was encouraging, including a big market. I suspect it just told me what I wanted to hear. Is that a known risk?**

Yes. Anthropic's Founder's Playbook for AI-native startups lists it as an Idea stage challenge called loss of objectivity, and says "Confirmation bias now comes with a research engine." In the guide's account, AI follows your direction. Asked to validate an idea, it finds supporting evidence. Asked to size the market, it finds the number that makes your TAM (total addressable market) look fundable. A founder who isn't asking hard questions can therefore build an elaborate, well-researched-looking case for a bad idea while feeling confident they are doing due diligence.